`citations: null` added to a `compaction` block makes the Claude API reject the request. In on-demand compaction (beta `compact-2026-09-04`), that block is the returned summary, and fields the API didn't return trigger a 400 validation error like this one:

```
messages.0.content.0.compaction.citations: Extra inputs are not permitted
```

Send the block exactly as it was returned. A request that carries more than one `compaction` block gets a 400 too, so include exactly one, the newest.